A build engineer checks an SSH server that staff have Claude Desktop clone from in chats and tasks. The test for the upcoming older-servers change fails with `no matching host key type found`:

```bash
ssh -o "KexAlgorithms=-diffie-hellman-*,mlkem*,sntrup*" -o "HostKeyAlgorithms=-ssh-dss*,ssh-rsa*" -p 22 git.example.com
```

She adds a 384-bit ECDSA host key alongside the server's current keys and updates any client that pins the server's fingerprint. If the server's `HostKeyAlgorithms` setting doesn't allow ECDSA, she also adds the new key's type to that setting, such as `ecdsa-sha2-nistp384`. Then she reruns the check. The warning `REMOTE HOST IDENTIFICATION HAS CHANGED` can appear after a host key is added, and the fingerprint must be verified on the server before trusting it. These steps cover Claude for Government and Claude Desktop on third-party (3P), due by January 4, 2027.